**Who decides when a chat needs a sandbox**

Asking a question, brainstorming, or pasting in text for a summary usually keeps Claude in ordinary chat. Asking it to analyze a dataset, edit or create a file, run code, or act across connected tools leads Claude to upgrade the chat to a workspace, on its own judgment. No new conversation is needed: the work carries on in an isolated, Anthropic-managed cloud sandbox and comes back finished for the member to review. This one-conversation, two-mode behavior belongs to the unified Claude experience (Chat and Cowork unified) on Claude Enterprise.